The read-then-follow protocol is how an agent uses a repository skill, one found under `.claude/skills/` in a mounted GitHub repository, in Claude Managed Agents (beta, Anthropic-hosted `anthropic_cloud` environments). Once a request matches a skill, the turn's first call to the built-in `read` tool opens that skill's `SKILL.md`, and the agent follows those instructions instead of inventing a process. For `cookbook-audit` on `claude-sonnet-5-5`, the `read` calls show `SKILL.md` first, then the files that the skill ships (`style_guide.md` and `validate_notebook.py`), then the repository files that the work touches.